Can a developer skip testing for a familiar technique, such as adding caching to a Claude API application? No. What helped on one workload is unproven on another, so the technique must pass two checks on the tasks at hand: the project's quality eval and a measurement of the wait. Streaming and limits face the same two checks before anyone calls them an improvement. The claude-api skill's `/claude-api latency-optimize` workflow names all three explicitly as included in its rule for declaring a win.